**I'm new to administering Claude Tag. Our data warehouse only accepts connections from approved IP addresses. What do I ask our network team for?**

If your Claude Tag sessions run in an Anthropic-hosted environment, ask them to put Anthropic's outbound IP addresses on the warehouse's allowlist. Anthropic publishes these in its list of outbound IP addresses, and whoever writes the rule should consult that list at the time they create it. The same step applies to any service you want to connect that filters by source IP, for example an internal API or a GitHub organization with an IP allow list. For sessions behind a self-hosted Agent Proxy, first check where each kind of request originates, because the requests the proxy forwards come from your own network.